**Turning on tool search for Claude in Python**

*How do I enable tool search? Python example, please.*

Make two changes to your tools list. First, add the `tool_search_tool_bm25_20251119` tool, which Anthropic provides and Claude uses to look up your other tools. Second, put `"defer_loading": True` in the definition of every tool Claude should look up.

```python
tools = [
    {"type": "tool_search_tool_bm25_20251119", "name": "tool_search_tool_bm25"},
    {
        "name": "create_github_issue",
        "description": "Open an issue in a GitHub repository",
        "input_schema": {
            "type": "object",
            "properties": {"title": {"type": "string"}},
        },
        "defer_loading": True,
    },
]
```

Here the definition of `create_github_issue` stays out of what Claude reads until Claude searches for it. Skip `defer_loading` on tools used in almost every request, because each lookup costs a little speed.